**Surely editing a memory counts as updating its store? I'm subscribed to every `memory_store.*` webhook type and edits produce nothing.**

That silence is by design. Claude Managed Agents deliberately has no `memory_store.updated` webhook. The store-level types are `memory_store.created`, `memory_store.archived` and `memory_store.deleted`. Individual memories and memory versions emit no webhook events at all, and an environment's self-hosted work items don't either.

Even deleting a store, which cascades to its memories and versions, sends only the single `memory_store.deleted` event with no per-memory events. To track changes to individual memories, poll the memory-versions endpoints instead of waiting for a push.